OpenTelemetry tracing is the option to set up when data from Claude Managed Agents (beta) belongs in your own observability platform. With it, a session's turns, model requests, and tool uses show up there. It is not the only way to look at a session: the session viewer in the Claude Console shows what the agent did and requires no code, though access is limited to Developers and Admins.